`event.isSessionError()` and `event.isSessionStatusTerminated()` call for opposite handling in a Claude Managed Agents stream loop written with the Anthropic Java SDK. The first identifies a session error event, after which work can stay open, so the loop continues reading. The second identifies a terminated event, and the loop should break. Both are checked on events from `client.beta().sessions().events().streamStreaming(session.id())`.

```java
if (event.isSessionError()) {
    System.out.println("\n[Error]"); // keep streaming
} else if (event.isSessionStatusTerminated()) {
    break;
}
```